Who has been calling your encryption key or reaching your Amazon S3 bucket? For resources connected to a Claude Platform workspace, your own logs answer that question. Compare the callers you see there with the Anthropic account and identity that setup names, and tell your Anthropic account team about any other caller. This is how you check who reaches the bucket and customer-managed key used with Enterprise Frontier Safeguards, a beta feature.